Before a language school commits to a series of YouTube lessons, its marketing coordinator has to learn what rival schools publish, how those videos perform, what is said in them and how viewers respond. Watching and noting it all by hand would take him a long time.

The vidIQ connector in the Claude marketplace addresses this kind of research. Its listing says it lets Claude research eight things on YouTube: keywords, trends, outlier videos, channels, competitors, transcripts, comments and performance data. Each of his questions has a counterpart in that list. Channels and competitors match what the rival schools publish, performance data matches how the videos do, transcripts give the spoken content, and comments show the viewer response.

With vidIQ added through the listing's "Add to Claude" button, he can put these YouTube research questions to Claude.